Freeing an agent from waiting on a tool and removing that tool call's time limit are separate matters in Claude Managed Agents. In a session with async tools (beta, select models), the agent can reply and work while a call runs, yet the call is held to its time limit all the same. Only one group of calls is excepted from this rule: those that run as MCP Tasks.